`anthropic.lib.tools.agent_toolset` exposes a constant named `DEFAULT_MAX_FILE_BYTES` in the `anthropic` Python SDK 1.x. In 0.x the same agent toolset constant was `READ_MAX_BYTES`. The old name was removed rather than kept alongside the new one, so imports and all references to it need updating during the upgrade.

```python
# 0.x
from anthropic.lib.tools.agent_toolset import READ_MAX_BYTES

# 1.x
from anthropic.lib.tools.agent_toolset import DEFAULT_MAX_FILE_BYTES
```